**"Single sign-on isn't configured for your organization yet."**

In Claude for Government, this sign-in error means that the person's email domain is verified but no identity provider is connected. The identity provider is the agency's sign-in system, such as Microsoft Entra, Okta, or ADFS. The fix is for a tenant administrator to connect single sign-on on the Identity and access page. Primary Owners and tenant administrators can use the emailed link.